A university instructor runs a game design course in which students build small projects in Unity with the help of Claude Code. She is writing a handout about Unity's official plugin for Claude Code and has one practical question: does she need to teach students a step for switching on the plugin's specialist guidance whenever they sit down to work?

According to the Unity plugin's listing on the Claude marketplace, its skills load automatically when a user works on a Unity project in Claude Code. The skills are the plugin's curated content for game development, monetization, and performance optimization. The condition for loading is the kind of project: the user has to be working on a Unity project, and doing so in Claude Code. Her handout can therefore tell students that, with the Unity plugin, working on their Unity projects in Claude Code brings the skills in automatically.